The charter of the MCP Infrastructure Working Group, in the Model Context Protocol project, directs the group to start with gaps and repeated manual work. Infrastructure that works well should stay in place. Changing an existing setup, its ownership or another team's infrastructure needs agreement with the responsible owners. Taking over services or requiring migrations without agreement from their owners is out of the group's scope.